**Precedence of a group-level installation setting**

A group-level installation setting in the Claude Enterprise Plugins API controls how one group's members get a plugin, and for those members it wins over the organization-wide value. The two values are not combined. Take a plugin whose organization-wide value is `required` while a pilot group still carries `available`. Members of the pilot group remain on `available` for as long as that group setting exists, and removing it returns them to the organization's value.